**Q: We'd like longer outputs per model call on self-hosted Claude Managed Agents. Can I set the output cap as high as I want?**

No, it can't exceed the model's output limit. The field is `max_tokens` in the model's entry of `models.settings`, the file-only setting that changes the server's model catalog by model ID. It is the `max_tokens` value of each model call.

What you get by omitting it depends on the model. A model in the built-in catalog keeps its built-in value. A model that you add defaults to `64000`, unless its ID is a known model's ID followed by a hyphen and more text, in which case that default doesn't apply. Restart your servers after changing the file.